Auto mode and Manual mode are two modes that a Claude Code session can start in, and version 2.1.326 changed which one applies in a specific case. When a terminal or VS Code session has no mode set and the organization's policy hasn't loaded, the session now starts in auto mode, not Manual mode.